**Q: I thought auto mode meant no prompts at all, but my scheduled Claude Code run is sitting there waiting. What happened?**

Auto mode lets a classifier model allow or block actions that would otherwise need your approval, but it doesn't remove every prompt. A run of a Claude Code cloud scheduled task (formerly a routine, in research preview) on Anthropic's cloud can still stop and wait for you. Two examples:

- The action prompts even in auto mode, such as one that matches an ask rule.
- Blocks have reached auto mode's repeated-block thresholds, after which a permission prompt can appear in the run's session.

To answer, open the task's detail page, click the run, and respond to the prompt in its session.